**Q: IT says they pushed Claude to everyone's Outlook. What do I actually do to start using it?**

Once your admin has deployed Claude for Outlook, open Outlook, open any email, and select the Claude button. Then sign in with your Claude credentials. The button's location varies by client: in Outlook on the web and new Outlook on Windows, look under Apps on the message's action bar or More apps on the ribbon. Before you send a request, select the pin icon at the top of the Claude pane so it stays open when you move between emails.